**How can a customer see what our app is spending on their account under Linked billing, and how fresh are the numbers?**

They open the Linked platforms page in the Claude Console, at https://platform.claude.com/keys/linked-platforms. Access is for members of the customer's organization who hold the Admin or Billing role. For Linked billing, which is in beta for Claude Platform OAuth apps, the page carries two kinds of figures that update at different speeds. Your app's spend for the current month, shown against the cap, appears within about a minute. The month's cost and usage for your app refresh every few hours. When testing with a second organization of your own, the spend figure is the faster way to confirm a charge.